**SSH remote sessions in Claude Desktop: administrator controls**

SSH remote sessions in Claude Desktop are Code sessions that run on a remote host reached over SSH. Once an administrator has turned them on, three further controls become available. The administrator can hand users ready-made SSH connections, decide where users' Code sessions run, and restrict which files users download from a host. Ready-made connections come from the `sshConfigs` key, and the `disableDesktopLocalSessions` key turns off sessions that run on the user's own device.